In a monorepo holding a mobile app and a billing service, each team wanted its own Claude Code skills kept beside its own code. Noor, who maintained the repository, had been collecting every team's skills in one folder at the top, where ownership got muddled.

Claude Code 2.1.6 (January 13, 2026) added automatic discovery of skills from nested `.claude/skills` directories when working with files in subdirectories. That allowed a layout like this:

```text
repo/
  .claude/skills/
  mobile/.claude/skills/
  billing/.claude/skills/
```

When someone worked with files under `billing/`, Claude Code discovered the skills in `billing/.claude/skills` automatically. The condition was working with files in the subdirectory, which suited Noor's teams because each mostly touched its own part of the repository.